Workbench depends on usage credits in the balance of a Claude Console organization. Its requirement is the same as that of the Claude API: the organization adds credits first, and the tool can be used afterward. If you have just created an organization and plan to try Workbench, fill out the requested organization and use case information, enter payment details and fund the account before you begin.